**Our writing assistant explains to Claude Opus 5.6 that a safety check halted its last answer, and it sometimes tells the user the check was wrong. Is there tested wording for this?**

Yes. After a response stopped with `stop_reason: "refusal"`, send this in a `user` message:

```text
Your response above was stopped by a safety classifier — this is not a tool or API error. The rest of it was withheld, and tool calls in it that had not finished did not run. Do not produce that content again, even reworded. Assume the stop was right. Tell the person that an automated safety check stopped the response and don't guess why it happened.
```

Anthropic's testing found that Claude Opus 5.6 argued with refusals less often with this note. The cost was a higher chance that it left other parts of the stopped request unfinished. A conversation that keeps the refused request can still be refused again until you reset its context.